A small team sells a contract-summarizing tool for property managers. Every month someone exports usage numbers, works out each client's share of the Claude API bill in a spreadsheet, and sends invoices. Several clients already have their own Claude organizations and have asked to pay for their usage there.

Linked billing, a beta feature on the Claude API, fits this case. It lets a product bill Claude API requests to a customer's own Claude organization. The team sends each client to approve its OAuth app, and the client does so one time. That approval creates a connection between the client's Claude organization and one of the team's user profiles, which are records in the team's own organization that each stand for a customer. From then on, the team's back end can bill that client for requests by naming the connected profile.